**`claude mcp list` and its basic statuses**

`claude mcp list` displays the Model Context Protocol (MCP) servers configured in Claude Code, each with a status indicator.

```bash
claude mcp list
```

Three of the indicators describe the basic connection result:

| Status | Meaning |
| :- | :- |
| `✔ Connected` | The server is ready to use |
| `✘ Failed to connect` | The server didn't respond |
| `✘ Connection error` | The connection attempt threw an error |

Other indicators exist for cases such as authentication, approval, and policy blocks.